**`invalid_tag_value` and `tag_key_archived`**

`invalid_tag_value` and `tag_key_archived` are two `400` error codes from the Claude Admin API's project tags endpoints, which are in beta. The first means that a value breaks one of the rules for tag values, and sending a value that follows the rules fixes it. The second is about the key: the tag key named in the request is archived. Both appear in `error.details.error_code`.